An account serving end customers with Enterprise Frontier Safeguards is the wrong AWS account for zero data retention (ZDR) on Amazon Bedrock. If you plan to offer ZDR on Claude to your end customers (the customers of your company), select another account for it. Enterprise Frontier Safeguards also matters at the step where the retention mode is set to `none`: when the account, or a project, was set up for it, ask your Anthropic account team before you change that mode.